**`tool_use_id`, `agent_id` and `agent_type` in permission and hook data**

`ToolPermissionContext`, the context available to `can_use_tool` permission callbacks in the Claude Agent SDK for Python, exposed `tool_use_id` and `agent_id` starting in version 0.1.52. The two fields served to distinguish parallel permission requests. Hooks had received related fields earlier: version 0.1.46 added `agent_id` and `agent_type` to the tool-lifecycle hook inputs `PreToolUseHookInput`, `PostToolUseHookInput` and `PostToolUseFailureHookInput`.